**Q: The DMCA Takedown agent in Claude for Legal is just for writing takedown notices, right? We received one, so I assume it's no use to us.**

That assumption is mistaken, because the agent works on the receiving side too. DMCA Takedown, part of the `ip-legal` plugin in Anthropic's Claude for Legal, does three jobs. It drafts a takedown, it triages a takedown that was received, or it drafts a §512(g) counter-notice. One command covers all three:

```
/ip-legal:takedown
```

In your case the relevant jobs are triaging the notice and, if you choose to respond that way, drafting the counter-notice. The result is a draft that a lawyer reviews, verifies and takes professional responsibility for.